**Q: I'm about to run Anthropic's Clinical Trial Forecast skill for the first time. I assume the report comes as a stack of analysis chapters with a primer on methods up front?**

No. The report style guide of the clinical-trial-forecast skill, in the anthropics/life-sciences repository, rules out separate analytical chapters, a separate analysis essay and a methods primer. The order it sets is a short Summary, then a single narrative, then an appendix. Only two things may follow the appendix: the parameter table of the simulation model behind the forecast, and a short Methods note. The guide puts the whole report at about 6–9k words, and that count includes the tables. It also asks for the writing to stay crisp and to use bullets where possible.